On a freshly set-up laptop, a mobile developer named Sofia sees import errors from her rule plugin. Her colleague Ben has a different problem: his rule never matches the text he wrote it for.

The help for the hookify plugin, in anthropics/claude-plugins-official, treats these as separate cases. For import errors it advises checking that Python 3 is available and verifying that the hookify plugin is installed correctly. Sofia starts with:

```bash
python3 --version
```

For a pattern that doesn't match, the advice has three parts. Ben should test the regex separately from the rule. He should check for escaping issues and use unquoted patterns in the YAML frontmatter, as in `pattern: console\.log\(`. He should also try a simpler pattern first and refine it from there.